**Eleven auto-activating SEO skills in one plugin**

Eleven skills for search engine optimization (SEO) come bundled in a single plugin from the Claude plugin marketplace, and they activate automatically. Several concern the site itself: SEO audit, technical SEO, on-page optimization, broken link detection, internal linking and schema markup. Others concern content and keywords: content strategy, content briefs, keyword clustering and content translation. The remaining skill is AI visibility tracking. The plugin that contains all of them is SearchFit SEO.